Subtitles for a documentary distributor are translated by a worker pod on self-managed Kubernetes. Its developer wants a cluster-signed token to appear as a file in the container, at a location the Anthropic SDK knows about.

Workload Identity Federation (WIF) for the Claude API gets this from a projected volume. The pod names its Kubernetes service account, declares a `serviceAccountToken` source and mounts the volume read-only:

```yaml
spec:
  serviceAccountName: inference-worker
  volumes:
    - name: anthropic-token
      projected:
        sources:
          - serviceAccountToken:
              audience: https://api.anthropic.com
              expirationSeconds: 600
              path: token
  containers:
    - name: app
      image: your-registry/inference-worker:latest
      env:
        - name: ANTHROPIC_IDENTITY_TOKEN_FILE
          value: /var/run/secrets/anthropic.com/token
      volumeMounts:
        - name: anthropic-token
          mountPath: /var/run/secrets/anthropic.com
          readOnly: true
```

The mount path plus `path: token` gives `/var/run/secrets/anthropic.com/token`, the value of `ANTHROPIC_IDENTITY_TOKEN_FILE`. A complete pod spec also sets environment variables for the federation rule, organization and service account IDs, plus the workspace ID when the rule covers multiple workspaces.